A Claude API call from Ruby that gets a 429 Too Many Requests, 409 Conflict, 408 Request Timeout, or 5xx server error can be attempted three times in total with default settings. The same holds for a timeout or a connection error. The first attempt plus up to two more is the default retry behavior of the Anthropic Ruby SDK.